# Annotated response: what comes back when a plugin is created

Claude Enterprise organizations publish new plugins with the Plugins API call `POST /v1/organizations/plugins`, using an Enterprise Admin API key with the `write:plugins` scope. Claude Platform (Claude Console) organizations and organizations with HIPAA readiness enabled cannot use this API. Here is part of an example response:

```json
{
  "type": "plugin",
  "name": "sales-toolkit",
  "display_name": "Sales Toolkit",
  "served_version_id": "pluginver_01Km7tL4pR9xF5sU2zV3jP6q",
  "served_version_pinned": false,
  "latest_version_id": "pluginver_01Km7tL4pR9xF5sU2zV3jP6q",
  "manifest_version": "1.4.0",
  "owner": { "type": "organization" },
  "created_by": { "type": "api_actor", "api_key_id": "apikey_01Nq9vN6rT2zH7uW4bX5mR8s" },
  "content_scan": { "status": "processing", "assessment": null, "reason": null }
}
```

**Two matching version IDs.** The served version is the one that members receive, and the latest version is the newest. One request creates the plugin and its first version, provided that the upload meets the upload requirements. That first version is served, so both fields hold the same `pluginver_` ID, and `served_version_pinned` is `false`.

**Owner and creator.** This call makes an organization-owned plugin. The `api_actor` creator records the API key behind the request.

**Names and version string.** The caller submitted none of these as form fields. The API reads `name`, `display_name`, `description` and `manifest_version` from the uploaded files. Text that the caller can supply goes in `release_notes`, an optional field of up to 5,000 characters. It appears in claude.ai's version history and is returned on the version.

**Two nulls under `content_scan`.** With content scanning on, the scan has not reached a verdict at creation time, and its result arrives asynchronously.

The excerpt omits several fields of the full object, among them `components`, `reach`, `marketplace_id`, `organization_installation_preference` and `organization_installation_preference_inherited`.